eval-audit-and-sweep, a skill in Anthropic's cwc-workshops repository, describes two situations in which it should be used. In the first, a user wants to audit the quality and reliability of an LLM evaluation suite they already have. In the second, a user wants to determine which Claude model and which inference parameters give the best quality-per-dollar and quality-per-second for their specific task, which the skill approaches by running a parameter sweep over that same eval.